A piano teacher named Henrik wants his students' practice checklist to fill as much of his screen as possible. He asked Claude for iOS to make it as a custom widget, a Home Screen widget built in a chat, but his iPhone doesn't offer the biggest size.

The extra large size needs an iPad, or an iPhone with iOS 27. Henrik owns an iPad, so he can use it there. If the checklist is an older widget, he asks Claude to add the iPad size.

The basic requirements apply on either device: the latest version of the Claude app, plus iOS 26.4 or iPadOS 26.4 or later. Custom widgets are in beta on the Pro, Max, and Ultra plans. For his next widget, Henrik picks the newest Opus or Sonnet model, because Claude makes the best widgets with those.